**How to Start a Session with Learn with Coursera**

Learn with Coursera, a plugin in the Claude plugin marketplace on claude.com, acts as an AI learning advisor that builds a personalized Coursera experience around something you want to learn. These steps cover getting it started.

1. **Enable the Coursera connector.** The plugin requires it in order to search Coursera's catalog and to deliver content.

2. **Say what you want to learn in ordinary language.** The plugin activates automatically when it detects a learning goal. Its marketplace listing suggests prompts such as these:
   - "Teach me SQL for product management"
   - "I want to get better at negotiation"
   - "Help me prepare for a cloud certification"
   - "I need a real foundation in Python — I keep using AI but don't understand what's happening."

3. **Answer the question about your topic.** This is the first of three quick diagnostic questions. It covers both the subject itself and how that subject applies to your role.

4. **State your familiarity level.** The second question places you on a range that runs from "brand new" to "solid, want more."

5. **Give your preferred learning format.** The third question asks how you like to learn.

With those three answers, the diagnosis step is complete, and the plugin moves on to searching Coursera's catalog for content that matches them.